`limit` caps how many sessions one response from the Compliance API local session list (`GET /v1/compliance/apps/sessions/local`, Claude Enterprise only) can contain. Its default is 100 and its maximum is 500. Whatever the page size, the sessions arrive newest first, sorted by `created_at`. When several sessions share a `created_at` value, the server breaks the tie using a fixed order of its own.